An architect sketching the backend of a chess-coaching site saw the word "active" beside a model on AWS and assumed the team could call it the same afternoon. For the Mythos models in Claude in Amazon Bedrock, active does not mean open. Claude Mythos 5.1 (`anthropic.claude-mythos-5-1`) and Claude Mythos 5 (`anthropic.claude-mythos-5`) are active on the `bedrock-mantle` endpoint, but both have limited availability and require verification. The architect's plan needs to allow for that step before the site depends on either model.

Claude Mythos 5.2 is a separate case. Amazon Bedrock serves it only on the `bedrock-runtime` endpoint, so a design built on `bedrock-mantle` does not include it.